`featuresOptions` is the structure that holds feature configuration in the Zoom Video SDK UI Toolkit. The Zoom plugin's ui-toolkit skill says it covers audio and video options, chat, users, settings, virtual background, theme customization and view modes. Recording and captions are covered too, but both are paid features. Inside a config object, it looks like this:

```javascript
featuresOptions: {
  video: { enable: true },
  audio: { enable: true }
}
```